**Can I enforce one product setting across the whole agency in Claude for Government, or can each organization always change it back?**

You can enforce it. On the **Config** page of the Claude for Government tenant admin portal, a tenant administrator sets product settings that apply to every organization in the tenant. Locking is an optional additional step: when you lock a setting, organizations can't override it. If the goal is a single value across the agency that organization owners cannot alter, set the value on **Config** and lock it as well. The page is part of the tenant admin portal, so only tenant administrators can reach it.